**Q: How do I configure the Claude client in Go? I was hunting for a config struct to fill in.**

Configuration is passed as option arguments to `anthropic.NewClient`. In the Claude API Go SDK, those options come from a separate package that needs its own import line:

```go
import (
    "github.com/anthropics/anthropic-sdk-go/v2"
    "github.com/anthropics/anthropic-sdk-go/v2/option"
)
```

Two options cover the common setup cases. `option.WithAPIKey` supplies an explicit API key, as in `anthropic.NewClient(option.WithAPIKey("your-api-key"))`, and it is meant only for when a specific key must be injected. `option.WithHeader` takes a header name and a value, as in `anthropic.NewClient(option.WithHeader("anthropic-workspace-id", "wrkspc_..."))`, the form used with a key that is not scoped to one workspace. Without any options, the client resolves credentials from the environment.